**When the helper refuses a turn after you edit the system prompt**

You edit the system prompt on turn five of a message thread, and the Claude SDK helper won't send the turn. That is expected in this beta feature: from the first response onward, `system` and `tools` can't change, and the API likewise rejects a new value for a fixed field. The change needs a new thread. One option is a fork that you update before it sends anything. On a model with preserved thinking, avoid the fork for `system` or `tools` edits and strip the thinking blocks from the params. In any case, a new helper can be created from `thread.params`.